# Troubleshooting: `404` when updating a Claude API organization webhook endpoint

**Symptom.** A call to `POST /v1/organizations/webhooks/{webhook_endpoint_id}` comes back with `404`, as though the route were missing.

**Cause 1: the beta header is absent.** Organization webhook endpoints, which belong to the organization instead of a single workspace, are a beta feature of the Claude API. Every request must carry `anthropic-beta: webhooks-2026-10-07`. When that header is left off, the response is `404`, exactly as if this API did not exist, so the status looks like a wrong path. Compare your call with this complete one:

```bash
curl https://api.anthropic.com/v1/organizations/webhooks/$WEBHOOK_ENDPOINT_ID \
    -H 'Content-Type: application/json' \
    -H 'anthropic-version: 2026-10-21' \
    -H 'anthropic-beta: webhooks-2026-10-07' \
    -H "Authorization: Bearer $ANTHROPIC_API_KEY" \
    -d '{}'
```

The fields you want to change go in the JSON body in place of `{}`. The last path segment is `webhook_endpoint_id`, a string of at most 2048 characters that holds the ID of the webhook endpoint, so confirm that `$WEBHOOK_ENDPOINT_ID` contains that ID.

**Cause 2: the feature is not on for your organization.** Anthropic turns organization webhook endpoints on for each organization individually. Until that has happened for yours, requests return `404` even when the beta header is correct. The two causes share a status code, so rule out the header first: it is the one you can fix in your own request.

**An availability limit to check.** Organizations with HIPAA readiness enabled do not have access to organization webhook endpoints. If that describes your organization, editing the headers or the path will not make the feature available.